Take a Slack channel named `inc-web-7` that matches both `inc-*` and `inc-web-*`, each pointing to a different self-hosted environment. If both patterns sit in the same scope, Claude uses `inc-web-*`, which has more characters that aren't wildcards. If `inc-*` is set on the channel's workspace and `inc-web-*` is set for all workspaces, `inc-*` wins, because workspace scope is consulted ahead of all-workspace scope. Claude Tag applies this order when choosing an environment among several matching channel rules.